In a game-server hosting company's team chat, a bot answers "what can this team do?" and posts a confirmation whenever someone is taken off a team. Since an upgrade, the first answer is empty and the confirmation reads "removed from None".

The bot reads RBAC (role-based access control) groups and group members from the Claude Admin API, and Claude API version `2026-10-21` replaced a field on each. Groups stopped returning `roles`, and `role_ids` is the field to use. Group members stopped returning `group_id` in favor of `rbac_group_id`. That second change also applied to the response returned when a member is removed, which explains the broken confirmation.

The Python fix, for parsed JSON received under `anthropic-version: 2026-10-21`:

```python
role_ids = group["role_ids"]                      # was group["roles"]
member_group = member["rbac_group_id"]            # was member["group_id"]
removed_from = removal_response["rbac_group_id"]  # was removal_response["group_id"]
```